Server logs go to Claude Haiku 5.5 whenever a monitoring tool raises an alert, and the developer attaches as many lines as are available. Most diagnoses cost very little, yet the few with huge log dumps dominate the bill.

Claude Haiku 5.5 has two price tiers, chosen by prompt length. Prices are per MTok, meaning per million tokens.

| Prompt length | Input | Output |
| :-- | :-- | :-- |
| Up to 100,000 tokens | $0.10 / MTok | $0.50 / MTok |
| Over 100,000 tokens | $0.50 / MTok | $2.50 / MTok |

Both rates are five times higher in the upper tier, so a long prompt also makes the written diagnosis more expensive. Trimming logs to the period around the alert, so that the prompt stays at or under 100,000 tokens, keeps the request in the lower tier. Longer prompts still work within the 1M token context window at the higher rates.